When Anthropic works in your Amazon S3 bucket under Enterprise Frontier Safeguards customer-owned storage (beta), its access is divided so that each kind of work goes through a separate IAM role. There are seven roles in total, and you can tell them apart by their endings: `ingest`, `read`, `maintenance`, `media-erasure`, `verify`, `transcripts`, and `review`. Ahead of the ending comes `RoleDigest`, 20 characters particular to your setup, so the full pattern for a role name is `anthropic-efs-<RoleDigest>-<ending>`.